**Replacing a tunnel token in a manually provisioned cluster**

When the Anthropic Helm chart is installed without programmatic access (`setup.enabled: false`), it makes no API calls, so the operator replaces the tunnel token by hand. For MCP tunnels on Claude Platform, in research preview, the sequence has three steps. Open the tunnel detail page in the Claude Console and click **Rotate token**. Apply the new value to the Secret key `tunnel-token`. Finish with a rollout restart of `deploy/mcp-tunnel`.

```bash
kubectl -n mcp-tunnel create secret generic mcp-tunnel-token \
  --from-literal=tunnel-token='eyJ...' --dry-run=client -o yaml | kubectl apply -f -
kubectl -n mcp-tunnel rollout restart deploy/mcp-tunnel
```